**Which cloud account can host the project?**

An agency is quoting a job for a property-listing tool in which an agent crunches sales data inside a Linux container. The client buys through AWS, a sister company buys through Google Cloud, and the agency prototypes against Anthropic directly. The lead engineer needs to know whether one design can serve all three and how mature it is.

The feature that fits is Claude Managed Agents, whose cloud environments define the sandbox where an agent runs. It is offered on three platforms: the Claude API, Claude Platform on AWS, and Claude Models on Google Cloud (Anthropic managed). Its status is beta on every one of them, and the beta header is `managed-agents-2026-04-01`. The engineer can therefore plan for all three accounts, and should describe the feature as beta in the quote.